A freelancer named Yuki keeps a Claude project for client work and another for weekend experiments. She wants the experimental one to stay quiet, neither sending notes to her other projects nor receiving any from them.

A project is one ongoing conversation where Claude coordinates related tasks as threads, available in the Projects public beta on Pro, Max, Ultra, Team and Enterprise plans. The setting **Let this project and other projects message each other** controls whether a project can message your other projects and receive messages from them. It is on by default.

Yuki opens the experimental project at claude.ai/code or in the desktop app, selects **Settings** in its sidebar menu to reach **Project settings**, and turns the setting off in the General section. Whether Claude in other projects can read this one and manage its threads is a separate setting, **Let Claude access this project from elsewhere**.